**Three ceilings can stop a request that your customer funds**

Two of them are on the customer's side: the monthly spend limit of their Claude organization, and the spend cap that they chose for your app. The third is yours, namely the monthly spend cap attached to your organization's usage tier. Limits that you configure yourself, whether on your organization or on its workspaces, have no effect on these Claude API requests. The rules belong to Linked billing, a beta feature of Claude Platform OAuth that charges usage in your product to the customer who linked their organization.